**Reaching internal MCP servers within a zero-trust architecture**

Some enterprises already run internal Model Context Protocol (MCP) servers and want Claude Desktop to use them while their zero-trust architecture stays intact. A secure proxy to those servers achieves this and leaves the company in complete control of access, authentication and audit logs. Enterprises build that proxy as a desktop extension, an installable package that runs locally on the user's machine.